**`BetaMessageBatch` fields**

`BetaMessageBatch` is the Python SDK object that represented a batch from Anthropic's Message Batches API in the example output of the Claude Cookbook's batch processing tutorial (October 8, 2024). It came back from `client.beta.messages.batches.retrieve(batch_id)`. The printed object had nine fields:

- `id`
- `cancel_initiated_at`
- `created_at`
- `ended_at`
- `expires_at`
- `processing_status`
- `request_counts`
- `results_url`
- `type`

The value of `type` was `message_batch` in every printout, whether the batch was still in progress or had already ended.